Which platforms let a Claude Managed Agents session report a turn that a safety classifier refused? Two are listed: the Claude API and Claude Platform on AWS. On those two, the Managed Agents side is in beta and spans all models. Their Messages API side has the status available, also for all models, with a stopped stream ending in `stop_reason` `"refusal"`. The feature that carries these two statuses is streaming refusals.